# Handover note: Claude Console quirks for our EFS administrators

I'm passing on the Console work for Enterprise Frontier Safeguards (EFS), which we offer to our customers on Claude Platform. Most questions I received were about controls that people couldn't find. I've grouped them by what brings the task back within reach.

**Fix the role or a setting**

- **EFS eligible** needs the Organization Admin role plus accepted EFS terms. With both in place and still no control, write to the Anthropic account team.
- **Encryption keys** needs the same role, with **Organization** selected on the **Data retention** page. If a day has passed since we got access to EFS and it's still absent, ask the account team or contact support.
- **Configure** on the **Programs** page: when it's missing, check our access to EFS.

**Do something else first**

- **Use this workspace exclusively for one of your customers** is a checkbox that needs at least one user profile to exist. Create the customer's user profile, then look again, and ask the account team if it hasn't appeared.
- When the version you matched against isn't listed under **Eligibility list version**, start by matching the customer against the newest eligibility list.

**Switch to the API**

- The eligibility list can't be downloaded from the Console, so use the API.
- If the whole **Eligibility list version** control is missing, the Console can't record a list match. Mark a customer found on the list with the API.
- If **Add user profile** is missing, create the profile with the API.

Keep the two **Eligibility list version** cases apart: a missing entry calls for a fresh match, while a missing control calls for the API.